**I'm building a backend job that automates work across our whole Zoom account. Server-to-Server OAuth is the grant to use, correct?**

Correct. Among the common fix patterns in the Zoom plugin's token troubleshooting guide is making sure the app uses the right OAuth grant, and the guide pairs each grant with a purpose. Server-to-Server (S2S) OAuth is meant for backend automation across an account, which matches your job. User OAuth is the choice when an app acts on behalf of users. The guide also recommends the plugin's zoom-oauth skill as the first one to use, to understand which grant type you are using and why.